AES-256-GCM is the cipher MCP Inspector v2 applies to its `secrets.json` file once a key is supplied, with the key stretched by scrypt against a random salt for each write. It protects a file that leaks alone through a backup, snapshot, copy or commit, provided the key is high-entropy and did not leak with it. It does not stop anyone who can read the key or code running as the same user. Root and the `docker` group can read the file, the key, or the process memory holding decrypted values.